Porting a concert ticket alert agent's setup code from Java to Go, a developer searches for the list of permitted hostnames, because the agent now gets a 403 that names a venue's website as blocked. The agent uses a `limited` cloud sandbox on Claude Managed Agents (beta).

The environment setting is `allowed_hosts`. The Java and PHP SDKs spell it `allowedHosts`, and the C# and Go SDKs spell it `AllowedHosts`, so the Go code uses the capitalized form.

A 403 naming a blocked host, like this one, is the signal to check which hosts the environment allows. That error is different from the Claude API's sandbox-restriction errors, such as `Access restricted by network policy. Contact IT Administrator.` Those come from the Claude API, no spelling of the setting fixes them, and the call has to move out of the sandbox.